An activity that was indexed after its window closed can only be picked up by querying its time range again. A window-polling client of Claude Platform's Compliance API can do so on every poll, by starting a few minutes inside the previous window, or from time to time, through a reconciliation pass over an older window. Both approaches return Activity Feed records that were already collected, and the field used to drop those repeats is the activity `id`.